**Linking a GTK app to the native Zoom Video SDK library**

To call the native Zoom Video SDK from a Linux GTK program, the executable is linked to `libvideosdk.so`. The Zoom plugin's "SDK Wrappers and GUI Integration" guide references that file by path, in a `lib` folder under `${CMAKE_SOURCE_DIR}`, and supplies GTKmm, SDL2 and ALSA through three CMake variables listed ahead of it:

```cmake
target_link_libraries(SkeletonDemo
    ${GTKMM_LIBRARIES}
    ${SDL2_LIBRARIES}
    ${ALSA_LIBRARIES}
    ${CMAKE_SOURCE_DIR}/lib/libvideosdk.so
)
```

The target that receives all four is the guide's GTK sample executable, named `SkeletonDemo`. The plugin is partner-built and lives in Anthropic's knowledge-work-plugins repository.